Jorge Akhtar's engineering group creates new GitHub repositories almost every week. Each time, someone has to remember to add the new one to Code Review, and some slip through unreviewed.

An option added in the Claude Code 2.1.304 changelog removes that chore. In Code Review admin settings, there is now a choice to review every repository in a GitHub organization without selecting them one by one. The option also covers repositories added later, so a repo created next month is included without anyone returning to the settings page. Jorge can turn the option on once for his GitHub organization in place of picking repositories individually, and existing and future repositories in that organization are reviewed.